**Q: I put `additionalProperties: false` at the root of my schema for Claude's structured outputs. That covers the nested objects too, right?**

Setting it only at the root isn't enough. When you send a raw JSON schema for structured outputs on the Claude API (the feature that makes the response follow your schema), every object needs `additionalProperties` set to `false`, nested ones included. Here both the outer object and `contact` carry it:

```json
{
  "type": "object",
  "properties": {
    "contact": {
      "type": "object",
      "properties": {"email": {"type": "string"}},
      "required": ["email"],
      "additionalProperties": false
    }
  },
  "required": ["contact"],
  "additionalProperties": false
}
```

If your schema is loaded from a file or generated by code, check each object in it before passing it in `output_config.format`.